A mobile developer has tried every listed fix for a video bug in her company's remote-inspection app, and it persists. She wants to ask Zoom for help and needs to know what to gather and where to send it.

The Zoom plugin for Claude, a partner-built plugin in the anthropics/knowledge-work-plugins repository, gives four steps in its Zoom Video SDK troubleshooting reference:

1. Collect SDK logs.
2. Note the SDK version and platform.
3. Document the steps to reproduce the problem.
4. Contact Zoom Developer Support at https://devsupport.zoom.us/.

The first three steps come before the contact, so she has the logs, version, platform and reproduction steps ready when she writes in. The reference also lists the Zoom developer forum at https://devforum.zoom.us/ as a resource alongside the support site.